Each time a contracts manager asks Claude to review a confidentiality agreement, she retypes the same page of instructions, and she wants a way to store them. Skills serve that purpose. They are files containing instructions, scripts and resources that Claude loads dynamically when they are relevant to a task, and they package expertise into reusable workflows. Because Claude reads the file depending on the task, the guidance can be specific to one kind of document. Anthropic's legal team works this way: as of Anthropic's December 2025 article, Mark Pike and his colleagues write Skills to streamline the review of specific document types, from NDAs to third-party vendor agreements. The contracts manager could likewise put her NDA instructions into a Skill.